While reading a recap that Claude wrote of a long sweater-design chat, the maker of a knitting-pattern app is tempted to tidy the wording and discard an odd-looking string before saving it.

That recap is a `compaction` block from on-demand compaction, the Claude API beta that summarizes a conversation when the application asks. It carries three fields:

```json
{
  "type": "compaction",
  "content": "Summary of the conversation: the user is designing a cabled sweater in worsted wool.",
  "signature": "EuYBCkQY..."
}
```

`content` is the readable summary, and the odd string is the `signature`. The app may read the text, but it must send the block back exactly as the API returned it, signature included. Once the block has replaced the summarized messages, every later request holds exactly one `compaction` block, placed first in `messages`. Each of those requests also needs the `compact-2026-09-04` beta header, just as the summary request did.